**Five misconceptions about Claude data residency, corrected**

Claude Platform has two geographic settings: inference geo (`inference_geo`, where the model runs) and workspace geo (where data rests and endpoint processing happens).

**"Each geo has its own rate limit."** Rate limits are shared across all geos. There are also just two inference geos to choose from, `"us"` and `"global"`.

**"The US-only multiplier only touches the invoice."** It also reaches Priority Tier, for those who hold a commitment. A token consumed with `inference_geo: "us"` burns 1.1 tokens of committed TPM (tokens per minute). Other pricing multipliers, prompt caching among them, affect burndown rates in the same manner.

**"Long-context prices are exempt from the multiplier."** Claude Haiku 5.5 has higher prices for prompts over 100,000 tokens, and the 1.1x US-only multiplier applies to those higher prices too.

**"The old global routing opt-out disappeared, so our traffic went global."** Organizations that had opted out were migrated automatically. Their workspaces received `allowed_inference_geos: ["us"]` and `default_inference_geo: "us"`, so requests with those workspaces' keys still run on US-based infrastructure. Nobody has to change code or take any action, and legacy model pricing didn't change with the migration.

**"We can adjust workspace geo later."** Workspace geo is chosen when the workspace is created and can't be altered afterward. `"us"` is currently the one value available. The workspace's allowed and default inference geos, by contrast, can be updated.